# Code review: upgrading a Python service to Claude Opus 5.6

The pull request changes the model name in an Anthropic Python SDK call and cuts the output limit:

```python
client.messages.create(
    model="claude-opus-5-6",
    max_tokens=12000,
    thinking={"type": "enabled", "budget_tokens": 10000},
    messages=[{"role": "user", "content": "..."}],
)
```

**Blocking comment on `thinking`.** This line sets a manual thinking budget, known as extended thinking. The Claude API answers `budget_tokens` with a 400 error on Claude 4.7 and later models, which includes Claude Opus 5.6. The call needs adaptive thinking, where Claude determines how much to reason.

**Comment on thinking depth.** The author asked which effort level corresponds to a budget of 10000. Please don't map the budget onto a level. Depth is set with `output_config.effort`, and the way to choose it is to start from the recommended effort levels and run our evaluation set at different levels.

**Comment on `max_tokens`.** The limit covers thinking and response text combined, so it has to accommodate both. Watch for `stop_reason: "max_tokens"` during testing. If it appears, either increase the limit or reduce effort.

**Suggested replacement**, with `high` as an example value until the evaluations are done:

```python
client = anthropic.Anthropic()

client.messages.create(
    model="claude-opus-5-6",
    max_tokens=16000,
    thinking={"type": "adaptive"},
    output_config={"effort": "high"},
    messages=[{"role": "user", "content": "..."}],
)
```

When the Go and C# services get the same upgrade, look for `BudgetTokens`, `OutputConfig.Effort`, and `MaxTokens`. The Java and PHP equivalents are `budgetTokens`, `outputConfig.effort`, and `maxTokens`.